**How many tokens is the server holding?**

The answer comes from the client's own history, not from the stored copy. Run token counting over every message of the conversation together with its `system` and `tools`, and the result is the size of the whole conversation. The workaround is needed because token counting doesn't support message threads, the beta feature (header `message-threads-2026-08-12`, request field `thread`) with which the Claude Messages API stores a conversation between requests. Message Batches are in the same position: batched work can't use a thread.